**Where the brief and the opponent come from in Claude's example debate simulator**

A debate rehearsal needs both material to argue against and an opponent to deliver it. In Claude Academy's example, Claude supplies the material as a brief covering the 3 strongest arguments against the user's position, supported by evidence, and supplies the opponent as a persona committed to the other side. Both are produced in the Research Phase of the Debate Practice Simulator artifact.